The marketing coordinator at a regional bike shop chain knows what he wants to say about the spring tune-up offer, but he has no idea how to get from a paragraph of notes to a finished video. Someone has to decide the structure, make each piece and put it all together, and his team is just him.

Runway Agent handles that sequence. It is the agent at the center of Runway Creative, an AI platform for generating and editing video, images and audio, and it is powered by Claude. Its work runs in three stages. First it turns a brief, the short description of what is wanted, into a plan. Then it builds the assets that the plan calls for. Finally it assembles them into the finished piece. For the coordinator, his notes about the tune-up offer would serve as the brief that starts the process.